**`ReadMcpResourceTool` output in the Claude Agent SDK for TypeScript**

`ReadMcpResourceTool` returns the contents of a requested MCP (Model Context Protocol) resource. In the TypeScript Agent SDK the result is typed as `ReadMcpResourceOutput`, an object with a `contents` array and an optional `error` string. Each item in `contents` has a required `uri`. The strings `mimeType`, `text` and `blobSavedTo` are all optional on an item.

```typescript
type ReadMcpResourceOutput = {
  contents: Array<{
    uri: string;
    mimeType?: string;
    text?: string;
    blobSavedTo?: string;
  }>;
  error?: string;
};
```